**Q: I assumed my Admin API key works for anything under `/v1/organizations/`. Can I use it to fetch a federation rule?**

No, that assumption doesn't hold for this endpoint. The Claude API's Get Federation Rule endpoint, `GET /v1/organizations/federation_rules/{federation_rule_id}`, does not accept Admin API keys. It requires an OAuth access token that carries the `org:admin` scope.

You can get such a token by running `ant auth login --scope org:admin` or from a workload identity federation rule, which is an authorization rule that binds an external OIDC identity to Anthropic and mints OAuth access tokens. Send the token in the `Authorization: Bearer` header of your request.